A student volunteer set up automatic reviews for newcomers on his robotics club's repository. Someone new then sent a change from their own fork of the project, and no review appeared. He wonders what he broke.

He copied the "Review PRs from External Contributors" workflow from the Claude Code Action solutions guide (`docs/solutions.md` in `anthropics/claude-code-action`), and what he saw is the behavior the guide warns about. As written, that workflow doesn't run Claude on pull requests from forks, and forks are where first-time contributors' pull requests come from. Claude Code Action, the GitHub action that runs Claude Code on pull requests and issues, skips pull requests from forks unless `allow_fork_prs` is `true`.

The guide's advice is to read the action's Security documentation before allowing fork pull requests, so that is his next step ahead of any change to the setting.